**We script our infrastructure and avoid click-through setup. Is the Claude Console wizard the only way to register an Okta workload for federation?**

No, you can send the same values to the Admin API instead. Either route produces the three resources that Workload Identity Federation needs for the Claude API: a federation issuer for your Okta custom authorization server, a service account and a federation rule.

Should you want the guided route after all, open the Workload identity page in the Claude Console at `platform.claude.com/keys/workload-identity`, click **Connect workload** and select **Custom OIDC**, the option used for Okta. The wizard walks you through registering the issuer, creating the service account and creating the rule.